When a scheduled or manual trigger of a Claude Managed Agents deployment produces no session, the run's record holds a string that names the failure. You might see `session_rate_limited_error` or `vault_not_found_error`, or one of the two concerning archived resources, `agent_archived_error` and `environment_archived_error`. Other values can occur as well. In this beta API, the field to read is `error.type` on the `deployment_run` record (ID prefix `drun_`).